**Results for computer toolset calls**

Computer toolset results on the Claude API follow a one-to-one rule: each call Claude makes to `computer_toolset_20260801` gets its own `tool_result`, and all of them go in the next `user` message. Every result repeats the marker shown below. An image is needed only when answering `screenshot` or `zoom`; for any other member tool (the toolset's individual actions), `OK` is enough.

```json
"toolset_name": "computer"
```